Someone forwarded a product manager at a fan-fiction site a monthly price for moderating with Claude. Her site hosts far fewer and far longer comments, so she needs to know what the quoted number was built on.

Anthropic's estimate models a social media platform with four assumptions: 1 billion posts per month of 100 characters, 1 token per 3.5 characters, 3% of messages flagged, and 50 output tokens per flagged message. The 100 billion characters come to 28.6 billion input tokens, or 28,600 MTok (million tokens). The flagged share produces 1.5 billion output tokens, or 1,500 MTok. Those two totals are multiplied by a model's input and output prices, such as $0.10/MTok and $0.50/MTok for Claude Haiku 5.5.

She can rerun the steps with her own volume and comment length. The figures rest on Anthropic's batch processing prompt for moderation and might not match actual costs.